Halfway through a long manuscript editing session, a writing tool wants to adjust effort for one message on the Claude Messages API. A first per-message effort change may mean sending a beta header that earlier requests lacked, so the developer planned to attach it from the first turn to protect the prompt cache.

Anthropic's October 21, 2026 test found no cache break from a late header. It ran Claude Fable 5.1, Claude Opus 5.5, Claude Sonnet 5.5, and Claude Haiku 5.5 on 5,000-token conversations, and all but Claude Fable 5.1 on 100,000-token ones, with one-word replies throughout. The request that first sent a beta header read everything the previous request had cached, all 54 times. A mid-conversation system message with no beta header did likewise, all 15 times. On that evidence, the header can wait until the tool needs it.